A marketing agency keeps each client project in its own Workspace on the Claude API. Dmitri is wrapping up the project for a furniture brand and needs only the keys for that one project, but his script prints keys from across the organization.

The List API Keys endpoint, `GET /v1/organizations/api_keys`, narrows results with `workspace_id`. This optional string query parameter filters the list by Workspace ID, an identifier that looks like `wrkspc_01AbCdEfGhJkLmNpQrStUvWx`. Dmitri adds the furniture project's ID to the URL:

```bash
curl "https://api.anthropic.com/v1/organizations/api_keys?workspace_id=wrkspc_01AbCdEfGhJkLmNpQrStUvWx" \
    -H 'anthropic-version: 2026-10-21' \
    -H "Authorization: Bearer $ANTHROPIC_API_KEY"
```

The filtered response is still paginated, so if its `has_more` field is true, more results exist beyond the page he received.